Complex differential equations, chemical structures and real-time socioeconomic data are the three subjects that a Claude Marketplace listing picks as examples: solving the first, analyzing the second and querying the third. The listing claims that an AI doing this work needs a "computational brain" to produce technical results that are verified, high-level and trustworthy, and says that its product supplies one. That product is the Wolfram MCP Server, listed under Wolfram.